After a calculator tool returns `6912`, a Messages API request (to `claude-opus-5-6`, say) may come back empty with `stop_reason: "end_turn"`. One likely culprit is a user message built like this in Python:

```python
"content": [
    {"type": "tool_result", "tool_use_id": "toolu_123", "content": "6912"},
    {"type": "text", "text": "Here's the result"},  # incorrect
]
```

A conversation in which user text trails each tool output sets a pattern, and Claude follows it by closing its turn. Delete the text block, leaving just the `tool_result` whose `tool_use_id` refers to the original `tool_use`.